A small agency has three jobs this month: a C# service built on Managed Agents, a Ruby script that submits batches, and a Rust tool that works with files. The lead developer has been collecting snippets by hand for each language, and some of them no longer match the SDKs the agency installs.

The `/claude-api` skill in Claude Code covers all three. Version 2.1.353 (December 18, 2026) improved it with a guide for Managed Agents in C#, and with guides for batches and files in both Ruby and Rust. The same release brought code that fits the current Anthropic SDKs and uses their built-in helpers.

In each project, the developer can invoke the skill in Claude Code:

```text
/claude-api
```